**Why an archived memory store is missing from the list**

A memory store that has been archived does not show up in a plain call to `GET /v1/memory_stores` on the Claude API, because this beta endpoint, List Memory Stores, excludes archived stores unless told otherwise. A developer who wants archived stores listed as well has to ask for them in the query string. The switch for this is the boolean parameter `include_archived`: pass `include_archived=true`, since omitting it is the same as passing `false`.